Primitive annotations are a topic that the Model Context Protocol (MCP) roadmap assigns to the Core Primitives Working Group, in addition to the group's three tool result problems. The group has a decision to make about content annotations. Either they apply to tool results and resources, or they are deprecated if they are not useful. The charter of 2026-11-11 did not record an outcome.